**Q: After a few months of approving and bouncing drafts in the legal-clinic plugin's review queue, is there anything a professor can learn from all that activity?**

The supervisor-review-queue skill in Anthropic's Claude for Law School Clinics plugin treats the queue as teaching data and distinguishes two kinds of pattern.

A pattern in returns, meaning items the professor sent back with a note, calls for a coaching conversation. The skill's example is "Student X keeps missing the service requirement".

A pattern in edits, meaning changes the professor made before approving, calls for a `/ramp` update for the next semester. Here the example is "Everyone's demand letters are too long".

This data exists only in clinics that chose the "formal review queue" supervision style, since the skill is otherwise dormant.